**My Claude sign-in finished, but no ID token came back. What did I likely miss in the authorization request?**

Check whether `scope` includes `openid`. With signing in with Claude (in beta), an app gets an ID token only when that scope is requested. The `scope` parameter itself is required and holds one or more sign-in scopes, for example:

```
openid email
```

Confirm too that the value is in the right place. In a standard authorization request, the authorization request parameters go in the query string. In a pushed authorization request (PAR), they go in the body of the request. Either route is accepted, and `scope` is mandatory in both.